Fatima builds a plugin for a video team and wants it to ask each editor which folder holds their exports. She wrote the prompt definition with a `label` and a `placeholder` field, and validation rejected it.

In a Claude Code plugin manifest, each value under `userConfig`, the key for values that users are prompted for, is a strict object. Any unknown key fails validation, which rules out both of her invented fields. Three fields are required. `type` is one of `string`, `number`, `boolean`, `directory` or `file`. `title` is the label in the configuration dialog. `description` is the help text displayed beneath the field.

```json
{
  "userConfig": {
    "export_dir": {
      "type": "directory",
      "title": "Export folder",
      "description": "Where finished videos are saved"
    }
  }
}
```

Her label text moves into `title`, and her hint moves into `description`.